Because AI is speeding up both the discovery and the exploitation of security vulnerabilities, defenders should apply highly capable models to their own defenses; Anthropic called this the clearest response in an article dated May 21, 2026. Teams do not all adopt such models the same way. Anthropic named three routes: using Claude directly, using a platform the team already runs, or working with a services partner familiar with its environment. That variety was its stated reason for working with partners building on Claude Opus.